**Low freedom in skill-creator**

Low freedom is the tightest of the three levels of specificity (high, medium and low) described by the skill-creator skill in Anthropic's financial-services repository. A low-freedom skill relies on specific scripts with few parameters. The guide recommends this level when operations are fragile and error-prone, when consistency is critical, or when a specific sequence must be followed.